# Decision guide: who bills and who handles conversations in Claude Desktop on 3P

In third-party (3P) mode, Claude Desktop sends model inference through whichever provider you configure. The options are Google Cloud's Agent Platform, Amazon Bedrock, Microsoft Foundry, Claude Platform on AWS, Claude Models on Google Cloud (Anthropic managed), a compatible gateway, and the Anthropic API. The general rule is that the provider bills inference under your agreement with it. This guide compares five of those routes by two questions: who bills, and where conversations go.

**Choose Google Cloud's Agent Platform or Amazon Bedrock** when the cloud provider should both bill and govern data handling. The app sends conversation content to your configured inference endpoint and nowhere else, and it stores the content on the local device. Google Cloud governs data handling at the endpoint for Agent Platform, and Amazon Bedrock does so for Bedrock. Your compliance posture then comes from the inference provider and the device environment that you control.

**Choose Claude Platform on AWS** when you want AWS to bill the usage and Anthropic's Commercial Terms of Service to govern the conversations. On this route, conversations are sent to Anthropic.

**Choose Claude Models on Google Cloud (Anthropic managed)** for the same arrangement on Google's side. Google Cloud bills, conversations go to Anthropic, and the Commercial Terms govern them.

**Choose the Anthropic API (the Claude API)** when everything should sit with Anthropic. Inference billing and data terms both fall under your Anthropic agreement, and Anthropic processes conversation data under it.

The cloud vendor's name does not settle the data question. AWS and Google Cloud each appear in two options, and in each pair, the one that sends conversations to Anthropic is Claude Platform on AWS or Claude Models on Google Cloud (Anthropic managed).